A finance graduate student is writing a case analysis of a biotech company. She has five long documents attached in Claude and wants the analysis to think hard about how cash burn, trial timing and patent dates connect. Her workaround so far has been to type "please be thorough" at the end of every message.

Claude has a setting for this. The effort level, found in the model menu, sets how deeply Claude reasons, and it is worth raising for multi-document financial analysis. She opens the model menu, raises the effort level and sends her request with the 10-K, 10-Q, proxy, trial protocol and patent filings attached together. The setting governs depth of reasoning; the documents still matter most, since what Claude gives back is mostly determined by what it is given to read.